Novelists work through revisions with a manuscript feedback tool, sending many short follow-ups in sessions that stay well within the context window. Its developer cares most about getting cached input reused on each follow-up, and customers can choose among several Claude models.

Keeping every thinking block from earlier turns maximizes prompt cache hits, because retained blocks preserve the cache and lower input token costs. On the Claude API, the context editing beta expresses this with `"keep": "all"`, shown in the Python SDK:

```python
response = client.beta.messages.create(
    model="claude-opus-5-6",
    max_tokens=16000,
    messages=messages,
    betas=["context-management-2025-06-27"],
    context_management={
        "edits": [{"type": "clear_thinking_20251015", "keep": "all"}]
    },
)
```

Stating it explicitly matters across model classes. Without the strategy, Claude Opus 4.5 and later keep all prior thinking, but Claude Haiku 4.5 keeps it only for the turn in progress. The trade-off is that retained thinking occupies context window space.